`engagementId` is the identifier by which the Zoom plugin's Contact Center Android runbook advises tracking state in a Zoom Contact Center integration. The runbook tells developers not to assume a single engagement forever. It also advises keeping service and channel state isolated per active engagement, and handling context-switch events without losing draft or chat workflow state. These points make up its fourth check, "Confirm Event/State Handling".